`"fallback"` is the content block type that records a switch point when the Claude API's beta server-side refusal fallbacks move a request from a declining model to the next one. There is one such block per model that ran and declined the turn, and sticky turns carry none. The Python SDK exposes the two models this way:

```python
for block in response.content:
    if block.type == "fallback":
        print(f"{block.from_.model} declined; {block.to.model} continued")
```

Note the trailing underscore on `from_`.